Hesitating over the Enter key, an engineer at a pet-food subscription company worries that calling the installer container a second time will repeat the whole first-time setup. All she wants is a new server certificate for the VM linking her shipments server to Claude.

Her stack is MCP tunnels for Claude Platform (research preview) on Docker Compose, installed with programmatic access. The renewal command, run from `mcp-tunnel/`, is:

```bash
docker compose run --rm setup renew-cert --output=dir:/data
```

The arguments after `setup` take the place of that service's `command`, which holds the `init` arguments, while its `entrypoint` stays. What actually executes in the container is `/setup renew-cert --output=dir:/data`.

No restart follows, because the tunnel's proxy polls `tls.cert_file` and reloads it automatically. Deployments provisioned manually have no `setup` service; they renew by signing a new certificate with their existing CA.